After working with Claude on a financial model in Excel, a user can request an investment memo or a summary deck without describing how the model is organized or which outputs matter, since Claude brings that understanding along. Manual copying and pasting of information between the apps is unnecessary as well. This automatic passing of context across multiple files is part of cross-app mode in the Claude add-ins for Microsoft 365.